**A leftover `assistant` message to delete before restarting**

Following a schema mismatch on a Claude message thread (beta), the new thread must leave out the faulty response. If you let the SDK manage the thread, don't count on that happening by itself: the params may still end with the mismatched `assistant` message, and removing it from `messages` is your job before the create request goes out. Refusals are simpler, as the refused turn is dropped and a fresh thread begins on the next turn. Both behaviors belong to the SDK thread helper.